`terraform apply` on `customer-bucket-setup-gcs.tf` creates the Google Cloud bucket for Enterprise Frontier Safeguards (beta) customer-owned storage, and it takes five `-var` values. Sign in and enable three services first, working in the folder that holds the file. The Claude Console dialog displays both `terraform` commands with your own values in place of these examples.

```bash
gcloud auth login
gcloud auth application-default login
gcloud services enable storage.googleapis.com --project acme-claude-storage
gcloud services enable cloudkms.googleapis.com --project acme-claude-storage
gcloud services enable iam.googleapis.com --project acme-claude-storage

terraform init
terraform apply \
  -var "project_id=acme-claude-storage" \
  -var "project_number=123456789012" \
  -var "organization_id=8a3f2c1e-5b7d-4e9a-a1c6-2f4e8d0b7c35" \
  -var "bucket_name=acme-claude-retention" \
  -var "region=us-east5"
```